**Resolving `forceLoginMethod`, `forceLoginOrgUUID` and `forceLoginGatewayUrl` conflicts**

`forceLoginMethod`, `forceLoginOrgUUID`, and `forceLoginGatewayUrl` are the Claude Code managed settings that an administrator must remove before LLM gateway credentials (`ANTHROPIC_API_KEY`, `ANTHROPIC_AUTH_TOKEN`, or `apiKeyHelper`) can be used on a machine with forced login. The other way out is on the user's side: remove the gateway credential and use the sign-in that the managed settings require. One of the two must be chosen, because forced login and gateway credentials cannot be combined.